**When `/rewind` cannot restore code changes**

Claude Code's `/rewind` command relies on file checkpointing to restore code changes, and it loses that ability when checkpointing is disabled. Checking the `fileCheckpointingEnabled` setting alone may not reveal the cause, because an environment variable can override that setting. Look for `CLAUDE_CODE_DISABLE_FILE_CHECKPOINTING`: a value of `1` turns checkpointing off. To see whether your shell defines it on macOS, Linux or WSL, print it:

```bash
echo $CLAUDE_CODE_DISABLE_FILE_CHECKPOINTING
```